**Self-test: recognizing five Claude API identifiers**

Each item gives an identifier from Claude Platform. Name the feature it belongs to and one thing a developer must know about it, then compare with the answer.

**1. `output_config.format`**
This is how Structured Outputs are used in the Claude API. It enforces a schema. Grammar compilation is part of the feature, as is caching.

**2. `thread`**
The field belongs to Message Threads and has its own rules. A thread can use `cache_control`. The warning to remember is that some features are unsupported with threads. Other topics that come with threads include replay, what ends a thread, how long one lasts, and the effect on price and rate limits.

**3. `SKILL.md`**
This names the file format that an Agent Skill uses. The skill as a whole is arranged as a folder structure, so the file format is only half of what an author needs to know.

**4. `/v1/skills`**
The Skills API is served at this path.

**5. `skills-2025-10-02`**
This identifier is a starting point for migration in the Skills API: there are steps for moving from it.

**Applied question.** A developer is building an assistant that must return schema-conforming output, keep a conversation in a thread, and work with skills over the API. Which identifiers appear in the plan, and what needs checking first?

*Answer:* The plan names `output_config.format` for the schema, `thread` for the conversation and `/v1/skills` for the skills. Because threads do not support every feature, the developer checks the other planned features against the list of those unsupported with threads before writing code.